When a ski resort's app retires its lift-status assistant for the summer, the developer deletes the agent file and its skill directory, runs `ant apply`, and gets only a warning. Both resources still exist. `ant apply` (`ant` CLI 1.30.0 or later) manages Claude API resources from files, and deleting a file leaves the matching resource in place until you ask for removal:

```bash
ant apply --prune
```

Pruning archives the resource, except for a skill, which is deleted. Here the agent is archived and the skill is deleted.

Renames follow from the same rule. Moving `environments/winter.yaml` to `environments/resort.yaml` declares a new environment under the new path, while the old environment stays in place until a prune removes it.